**First time using custom tools with Claude Managed Agents. My agent declares one called `run_tests`. Can I name the local TypeScript implementation `runTestSuite` when I hand it to the session tool runner?**

The variable can have that name, but the tool's `name` field must match the custom tool on the agent, so it stays `"run_tests"`. Define it with `betaZodTool`, a beta helper, and take `z` from `zod/v4`:

```typescript
import { betaZodTool } from "@anthropic-ai/sdk/helpers/beta/zod";
import { z } from "zod/v4";

const runTestSuite = betaZodTool({
  name: "run_tests", // named as on the agent
  description: "Run the test suite",
  inputSchema: z.object({ test_path: z.string() }),
  run: async () => "All 42 tests passed.",
});
```

Pass it in the `tools` array of `client.beta.sessions.events.toolRunner`, which runs allowed calls and sends their results.